**Uploading files when the browser executor cannot read the caller's filesystem**

Some deployments of the Claude Messages API browser toolset run a browser executor that cannot read the caller's filesystem. For those, the `file_upload` action accepts references to files that the harness has staged, in the field `document_ids`. Files located on the browser executor's own filesystem are named by file path instead, in the field `paths`. Both fields are optional string arrays with a minimum of 1 item. An input using an illustrative path:

```json
{
  "target": {"type": "ref", "ref": "ref_7"},
  "paths": ["/tmp/photo.png"]
}
```